**Does `.model("...")` behave differently from `.model(Model.of("..."))`?**

*Reviewing a colleague's code that uses the Anthropic Java SDK, I saw a plain string passed to `.model()` on `MessageCreateParams.builder()`. I'd have wrapped it in `Model.of`. Is one of us wrong?*

Neither of you is, as the two forms are equivalent. `Model` is an open, enum-like class whose `of(String)` factory method accepts any string, and the `String` overload of `.model()` simply makes that `of(...)` call on your behalf:

```java
import com.anthropic.models.messages.MessageCreateParams;

MessageCreateParams params = MessageCreateParams.builder()
    .model("some-new-model") // same as .model(Model.of("some-new-model"))
    .maxTokens(1024L)
    .addUserMessage("Hello, Claude")
    .build();
```

Builder methods that accept enum-like types often have such an overload, though it isn't promised for every one. Where it's missing, construct the value with `of(...)` yourself.